An agency builds menu-costing agents for restaurant groups and never knows in advance which cloud a client will sign with. It wants Claude to ration its tokens across long pricing runs, and it wants a default model that works wherever the agent lands. Task budgets, a beta Messages API feature set in `output_config.task_budget` with the `task-budgets-2026-03-13` header, provide that advisory allowance. Six models support them on every listed platform: Claude Opus 5.5, Claude Opus 5, Claude Opus 4.8, Claude Sonnet 5.6, Claude Sonnet 5.5 and Claude Haiku 5.5. Those six make up the whole list for Microsoft Foundry (hosted on Azure), the shortest of any platform, so a model on the Azure-hosted list also qualifies on the Claude API, Claude Platform on AWS, Google Cloud and Foundry hosted on Anthropic.